The head of product at a company releasing a drawing app for young kids skims only the headings of legal memos. Her counsel fears that the rules about children will end up as one sentence buried under a general heading.

The launch-review skill in the product-legal plugin of Anthropic's claude-for-legal repository addresses placement directly. It has sector hints, which point to industry-specific regimes on top of its base framework. If a hint fires and no dedicated category in the base framework covers it, the skill tells Claude to insert it as its own category. The skill's example is:

```
6a. Sector overlay — children / COPPA + CA AADC
```

The overlay is not to disappear into category 6, Regulatory, as an afterthought. The skill's reason is that the sector regime often supplies the controlling floor, so it gets a heading of its own.